`medium` effort combined with a time-matters sentence and an elapsed-time clock (a marker like `[elapsed 252s]` added before each request) outscored `low` effort on all three sets that Anthropic tried with a single Claude Opus 5.5 agent on the Claude API. The margin was 9.2 points on the DRACO research benchmark, 2.5 on Humanity's Last Exam and 11.0 on an internal physics set. It was the slower option, though: the typical task ran longer than at `low` by a factor of 1.2 to 3.2.